**Q: Our Agent Skill is pure writing guidance with no scripts. I assumed validation loops only work when there's code to run. Am I out of luck?**

No. In a Skill without code, a reference document can serve as the validator, and Claude does the checking by reading it and comparing the draft against it. With your own style guide saved as `STYLE_GUIDE.md`, the instructions could read:

```markdown
1. Draft your content following the guidelines in STYLE_GUIDE.md
2. Review against the checklist:
   - Check terminology consistency
   - Verify examples follow the standard format
   - Confirm all required sections are present
3. If issues found:
   - Note each issue with specific section reference
   - Revise the content
   - Review the checklist again
4. Only proceed when all requirements are met
5. Finalize and save the document
```

Step 3 creates the loop, and step 4 holds back finalizing until everything passes.